# Glossary: four terms for the life of Sealed Safety Data in Google Cloud Storage

These entries apply to Enterprise Frontier Safeguards (EFS), which is in beta, when a workspace's customer-owned storage is a Google Cloud Storage bucket. Customer-owned storage means a bucket that lives in your own cloud account.

**Sealed Safety Data.** This category holds prompts, responses, and model reasoning, encrypted in Anthropic's format. It exists for automated safety monitoring, and your team can't read it even though you own the bucket. EFS requires customer-owned storage for it.

**Retention period.** Sealed Safety Data remains in your bucket for only a limited number of days, and that span is called the retention period. Counting begins when you send the request. On Claude Platform the period is up to 28 days, and Claude Models on Google Cloud (Anthropic managed) has the same maximum.

**Deletion.** In Cloud Storage, the bucket's own lifecycle rules handle cleanup. They delete each object of Sealed Safety Data after that object is 28 days old.

**Permanent removal.** This second event follows deletion and shouldn't be confused with it. An object that the lifecycle rules have deleted is permanently removed at least a day later. One day is the shortest gap between the two events, so the gap can be longer.

The terms fit together in sequence. You send a request, which starts the retention period, and Anthropic writes the resulting Sealed Safety Data to your bucket. Once an object has passed 28 days of age, the lifecycle rules delete it, and a day or more after that it's gone permanently.